**Say an adverse event shows up soon after dosing, but the participant is also quite ill. How does the clinical-trial-protocol skill's five-level example scale handle that, and is the first rating final?**

That pattern fits "Potentially Related" in the NIH/FDA template from Anthropic's clinical-trial-protocol skill. The category covers events with some evidence of a causal relationship, such as onset within a reasonable time after administration, where other factors like the participant's clinical condition or concomitant events may have contributed. The first rating can change. An event that rates only "possibly related" soon after discovery can be flagged as requiring more information and later upgraded to "probably related" or "definitely related", as appropriate.